Farah administers two internal tool servers. One is reached over the network through HTTP, and the other runs locally as a process. She'd like to copy a single sign-in setup onto both.

The Model Context Protocol (MCP), specification 2026-07-28, treats the two cases differently. Its Authorization framework is meant for HTTP. An implementation on an HTTP-based transport SHOULD conform to it. An implementation on the STDIO transport SHOULD NOT follow it and retrieves credentials from the environment instead.

So Farah should apply the Authorization framework to the HTTP server and supply the local server's credentials through its environment. If neither arrangement suits a particular pairing, MCP clients and servers MAY negotiate custom authentication and authorization strategies of their own.